A cloud engineer at a manufacturing company is reading CloudTrail events for the S3 bucket behind a maintenance-manual assistant built on the Claude API. He sees an outside AWS account assuming roles in the company's account and can't tell whether the 12-digit number is the expected one.

Enterprise Frontier Safeguards (EFS, in beta on Claude Platform) gives him a value to compare. Setting up the bucket creates IAM roles, and every `AssumeRole` call into those roles should come from the Anthropic AWS account named in the setup file. Setup files from the Claude Console name this account:

```
804820989669
```

He opens **Event history** in AWS CloudTrail in `us-east-2`, whatever region the bucket is in, and compares the caller on each such event with his setup file. Any other caller goes to his Anthropic account team. The customer-managed key's log is checked against a different account ID.